In a bill-splitting app, a stronger model cautioned the coding agent that its rounding could drop a cent. The agent's own test passed, and the developer must decide whether that should settle the matter.

It shouldn't, according to Anthropic's suggested advice-handling block for the advisor tool (beta, header `advisor-tool-2026-03-01`), which tells the executor model how to treat its advisor model's guidance:

```text
Give the advice serious weight. If you follow a step and it fails empirically, or you have primary-source evidence that contradicts a specific claim (the file says X, the paper states Y), adapt. A passing self-test is not evidence the advice is wrong — it's evidence your test doesn't check what the advice is checking.
```

Two things justify departing from the advice: a followed step that fails in practice, or a primary source contradicting a specific claim. The block goes directly after the timing block in the system prompt.